Two nearly identical loops, one for missed events and one for live ones, have drifted apart in a moving company's quote builder, and each has its own flag for "the agent is finished."

For a Claude Managed Agents session created with async tools (`async_tools={"type": "enabled"}`, which lets the agent work while tool calls run), a Python client needs just one handler. Write `handle(event)` to return True when the turn is over and False otherwise. An event whose ID is already in the `seen` set returns False with no action, so repeats are harmless.

```python
def handle(event) -> bool:
    if event.id in seen:
        return False
    seen.add(event.id)
    # dispatch tool calls here
    if event.type == "session.status_idle":
        return event.stop_reason.type != "requires_action"
    return event.type == "session.status_terminated"

# inside the function that runs the turn
if any(handle(event) for event in itertools.chain(history, stream)):
    return
```

`itertools.chain` feeds in the listed `history` first and the live `stream` second, and `any` stops at the first event that ends the turn.